**Q: My new date formula shows 45337 and my 30% shows 0.3. What did I miss?**

The cells lack a `number_format`, the setting that controls how a value is displayed. According to Anthropic's xlsx skill, every new formula written with the Python library openpyxl needs its own `number_format`, whether for a date, a percentage or currency, because nothing infers one from the formula. Without it, a date appears as a plain number such as `45337`, and 30% appears as `0.3`. A percentage cell can be set like this:

```python
sheet['B10'].number_format = '0.0%'
```